**Which platform for a Zoom bot, and is there sample code to start from?**

The meeting-bots guide in the partner-built Zoom plugin for Claude marks the Meeting SDK for Linux as recommended for bots. It links two Zoom samples: the headless sample, labeled modern, at https://github.com/zoom/meetingsdk-headless-linux-sample, and the raw recording sample, labeled traditional, at https://github.com/zoom/meetingsdk-linux-raw-recording-sample. A Meeting SDK bot joins as a visible participant. If you need an invisible bot instead, the guide points to Real-time Media Streams (RTMS) as the alternative, with documentation at https://developers.zoom.us/docs/rtms/. The Linux SDK's own docs are at https://developers.zoom.us/docs/meeting-sdk/linux/.